A language-learning app builds its Amazon Bedrock model names by gluing `eu.` onto whichever Claude model is configured. The developer plans to try Claude Sonnet 5.6 and assumes the same trick will work.

It won't match Anthropic's listing. On `bedrock-runtime`, the leading piece is an inference profile prefix that decides where AWS routes the request, and five models are listed with only `global` and `us`:

- Claude Opus 5.6: `anthropic.claude-opus-5-6`
- Claude Sonnet 5.6: `anthropic.claude-sonnet-5-6`
- Claude Fable 5.1: `anthropic.claude-fable-5-1`
- Claude Mythos 5.1 (limited availability): `anthropic.claude-mythos-5-1`
- Claude Fable 5: `anthropic.claude-fable-5`

The deprecated Claude Opus 4.1 (`anthropic.claude-opus-4-1-20250805-v1:0`) is narrower still and takes `us` alone, without even `global`.

For the trial, the developer sends `global.anthropic.claude-sonnet-5-6` or `us.anthropic.claude-sonnet-5-6`. AWS adds prefixes over time, so its Anthropic model cards may show more.